# MCP server loading and inspection in Claude Code 2.1.285

Claude Code gets extra tools from MCP (Model Context Protocol) servers. The release of September 29, 2026, version 2.1.285, altered four rules about how those servers load and what can be seen of them.

The first rule concerned `alwaysLoad`. A server defined through `--mcp-config`, the Agent SDK or a plugin can be set to `alwaysLoad`, and an individual tool can state its own preference in its metadata:

```json
{ "_meta": { "anthropic/alwaysLoad": false } }
```

After the change, a tool carrying that `false` value stays deferred despite its server's setting.

The second rule reserved a name. In cloud sessions and on self-hosted runners, `widgets` became unavailable for your own servers. A server called `widgets`, or something spelled nearly the same such as `widgets_`, no longer loads there and has to be renamed.

Caching in cloud sessions was the third. When `MCP_DISCOVERY_CACHE=1` is placed among the cloud environment's variables, as opposed to a settings file, the session reuses the tool lists of your connectors after a restart. Other MCP servers stopped being cached and connect at startup.

The last rule limited inspection. Running `claude mcp get` on a stdio server that comes from a plugin no longer reveals its command, its arguments or the values of its environment variables. Only the variable names are still printed.